**Minimal configs are my thing. We do want dynamic workflows on our Claude Managed Agents (beta) agent, and `multiagent_20261001` gives them to us by default, so can I drop the field entirely?**

It would work when you create the agent or switch it to that type, since workflows are enabled there if the field is missing. The recommended practice is still to write `workflows` out in the agent configuration instead of leaning on the default.

Keep in mind that a missing field doesn't always mean "enabled": on a later update to an agent whose workflows were disabled, omission keeps them off. State the setting, and pair it with a line in the `system` prompt saying when the agent should start a workflow run, because workflows shouldn't be on without one.